**Is `high` the ceiling for effort on a Claude Managed Agents agent? And is effort its own field on the agent?**

`high` is the middle of five levels. Managed Agents (beta) accepts `low`, `medium`, `high`, `xhigh` and `max`, so two levels sit above it. The setting lives inside the agent's `model` object, next to the model's `id`, which means a bare model string cannot carry it.

Each level can be written as a plain string or wrapped in an object with a `type` key:

```
{id: "claude-opus-5-6", effort: "high"}
{id: "claude-opus-5-6", effort: "max"}
{id: "claude-opus-5-6", effort: {type: "max"}}
```

The last two lines request the same level, `max`, in the two accepted spellings.